**Stopping behavior of `--load-workers`**

In an MCP Inspector CLI run using `--load-workers`, a stop in one place reaches every generator process. When a single worker stops early, the CLI halts the others and gives them the same `stoppedEarly` reason. Pressing Ctrl+C halts all workers, and the merged summary is still printed. An outright worker failure is handled differently: after the remaining workers have stopped, the run exits with the failed worker's exit code, reported as `load_worker_failed`.